**How a target's sector changes its diligence checklist**

A healthcare target calls for checks on regulatory approvals, reimbursement risk and payor mix, while an industrial one needs equipment condition, environmental remediation and safety record reviewed. Consumer businesses add brand health, channel mix, seasonality and inventory management. Financial services companies add regulatory capital, compliance history and credit quality, and Software/SaaS companies add ARR (annual recurring revenue) quality, cohort analysis, hosting costs and SOC2. Claude is instructed to include these extras automatically under the dd-checklist skill from Anthropic's private-equity plugin in anthropics/financial-services.